**Q: I assumed we'd have to write every Claude Cowork plugin ourselves from nothing. Is that right?**

No. Anthropic publishes ready-made plugins for common knowledge-work roles, among them finance, legal, sales, marketing, customer support and product management. A plugin is a bundle of skills built around a job, together with the connectors and subagents those skills need. Anthropic builds and maintains each one as a starting point, which leaves you three routes: install one off the shelf and use it as it is, install it and then customize it to your team, or build your own. You'll find the published plugins in Cowork under Customize → Plugins.